An IT program lead has finished a small AI trial and must tell her board what a realistic path to company-wide use looks like. She wants a case with numbers and a time frame. According to Anthropic's case study, Advantage Solutions is scaling Claude Enterprise, the plan for putting Claude to work across an organization, from a 150-person pilot to thousands of users across the company. The pilot was executive-led, with the leadership team trained on Claude before anyone else. From there, the rollout expanded through marketing, communications and other functions. It is planned to continue through the end of 2026. Advantage, which serves consumer packaged goods brands and retailers in North America, began the deployment after an enterprise AI diagnostic in Q1 2026 carried out with the AI transformation firm Tenex.